**Q: I assumed an external artifact invite can only have its access level changed before it's accepted, and that re-sending one isn't logged. Is that how the Claude Compliance API treats them?**

Neither assumption holds. In `GET /v1/compliance/activities`, `claude_artifact_invite_role_updated` records a member changing the access level of an email invitation for someone outside the organization, and it applies whether the invitation was still pending or had already been accepted. `claude_artifact_invite_created` covers both inviting an outside email address and re-inviting it. The third member action, `claude_artifact_invite_revoked`, records withdrawing an invitation, which removes any access that the invitation had granted. In all three, the actor is the member who took the action, and the record sits in the artifact owner's organization.